**Q: I'm new to Claude, and a teammate told me to "add connectors" before using it for sales. What is a connector?**

A connector gives Claude access to a tool your team already uses, such as your calendar, email or CRM. After you add one, Claude can do two things in that app: search it and take actions in it for you. An action might be saving a draft or changing a record. In practice, you no longer copy meeting details, email threads or account data from one app to another. Claude works through your account in each connected tool, and depending on your permission setting, it asks for approval before taking an action.